Cutting cabinet parts from plywood with little waste is a puzzle, and a woodworking planner's developer wants Claude Sonnet 4.6 to reason it through first. His workaround so far is a prompt line begging the model to slow down.

Thinking is the feature that fits. With Anthropic's OpenAI SDK compatibility layer, models other than Claude 5 and later and Claude Mythos Preview need it turned on explicitly. Because the OpenAI SDK defines no `thinking` parameter, Python code sends it as an extra request body field through `extra_body`:

```python
response = client.chat.completions.create(
    model="claude-sonnet-4-6",
    messages=[{"role": "user", "content": "Fit six 12x30 inch shelves on one 4x8 foot sheet."}],
    extra_body={"thinking": {"type": "enabled", "budget_tokens": 2000}},
)
```

The client's `base_url` is `https://api.anthropic.com/v1/`. The thinking itself is not included in the response.